**403 from the Compliance API with a Console Admin API key**

*Activity Feed calls work with my Claude Console admin key. Requests for chats return 403 Forbidden. Same key, admin role. Why?*

That is the expected response. Within the Compliance API, a Console Admin API key (`sk-ant-admin01-...`) can reach the Activity Feed and also Safety Cases and Safety Notices, each depending on what was on or available when the key was created. An endpoint that requires any other scope answers with 403 Forbidden.

Chats need `read:compliance_user_data`, which is outside that set. The scope belongs to Compliance Access Keys (`sk-ant-api01-...`), which a primary owner or organization owner creates in claude.ai. Those keys are available only to organizations that are part of a Claude Enterprise tenant.